**I allowed a GitHub organization on the Claude Git providers page, but it says "Not linked." Did I do something wrong?**

Nothing went wrong. Allowing an account permits a link without creating one. Ask someone who owns the account on GitHub to link it, by either route available on Team and Enterprise plans.

With an Owner connection, an Owner or Claude Ship admin clicks **Connect** or **Add organization** in the GitHub section and installs the Claude GitHub App on an organization they own. With a member connection, the member signs in with GitHub and Claude can link accounts they own. That second route requires the app to be on the account first, so have them install it from github.com/apps/claude/installations/new.